Monthly API credits are a benefit of three Claude plans: Max, Ultra and Team. The credits are for the Claude API and come each month as part of the subscription. For an individual on the Claude Max plan, they sit alongside the plan's other benefits, such as higher usage limits than Pro, priority access to new models and access to Claude Code.